**Why one alert can produce several routine sessions**

A single alert can leave several Claude Code sessions running the same routine when the webhook that triggers it retries its request. Each POST that succeeds starts its own session, even if an earlier one carried an identical body. The cause is that the experimental Claude Code routine fire endpoint has no idempotency key to tie repeated requests together. A routine, in this setting, is a saved prompt, repositories and connectors that run unattended on Claude Code on the web.